# Pre-rollout checklist: Claude for M365 through an LLM gateway

Use this list before giving users the Claude for M365 add-ins (Excel, PowerPoint, Word, Outlook) over the LLM gateway connection path, in which requests travel through your gateway to the provider your organization has chosen.

- [ ] **Streaming passes through the gateway.** Confirm that the gateway supports Server-Sent Events (SSE) pass-through. A proxy configuration that strips or buffers SSE connections stops streaming responses from arriving at the add-in, and replies then hang or fail.

- [ ] **Every connector address starts with `https`.** Connectors are the MCP (Model Context Protocol) servers you configure. The add-in's own page uses `https`, so the browser refuses to send its requests to an address like `http://tools.example.com/mcp`. Put the MCP endpoint behind `https`, then list that `https` address.

- [ ] **Connectors were tested in the add-in itself.** A passing test in Claude Code or Claude Desktop isn't enough. Neither app enforces CORS (Cross-Origin Resource Sharing, the browser's rules for calls between origins), so a server can work there and still fail in the add-in. Check each server against the add-in's CORS requirements for connectors.

- [ ] **You know where the gateway sends requests.** Whether users get web search and code execution depends on that destination. The same dependency holds for the cloud provider on the Amazon Bedrock, Google Cloud Vertex AI, and Microsoft Foundry paths. Settle this before telling users that either feature will be there.